`memory_store_id` tells the `anthropic_beta_memory` resource of the Anthropic Terraform provider which memory store to create the memory in. Its value is a store ID of the form `memstore_...`, and the argument is required. Terraform cannot update it in place: a new value replaces the resource, destroying it and then creating it again.

```terraform
memory_store_id = anthropic_beta_memory_store.example_beta_memory_store.id
```